**Upgrading a `@beta` Claude Code Action workflow to `@v1`**

Bringing a workflow from `anthropics/claude-code-action@beta` to `anthropics/claude-code-action@v1` takes more than changing the tag. The `max_turns`, `model`, `allowed_tools` and `disallowed_tools` inputs are rewritten inside `claude_args` as `--max-turns`, `--model`, `--allowedTools` and `--disallowedTools`. Text held in `direct_prompt` or `override_prompt` moves to `prompt`, and `mode` is deleted because v1.0 detects it automatically.

```yaml
- uses: anthropics/claude-code-action@v1
  with:
    anthropic_api_key: ${{ secrets.ANTHROPIC_API_KEY }}
    claude_args: |
      --max-turns 10
      --allowedTools Edit,Read,Write
```

These steps are items on the "Step-by-Step Migration Checklist" in the repository's `docs/migration-guide.md`.